**Once the report from Anthropic's marketing plugin lands, Claude offers to help with next steps, doesn't it? I'd love some title tags written.**

It does, and title tags are on the list. After presenting the audit, the `/seo-audit` skill tells Claude to ask "Would you like me to:" and then offer five options. Claude can draft content briefs for the top keyword opportunities, or create optimized title tags and meta descriptions for your key pages. It can also build a content calendar based on the gap analysis, dive deeper into any specific part of the audit, or run the same analysis for a different competitor or domain.